Interleaved thinking, Claude's reasoning between tool calls, is provided differently by two Claude Platform products. In the Messages API it is on by default, as part of adaptive thinking. In Managed Agents it is always on, because it is part of adaptive thinking and Managed Agents sets adaptive thinking itself. Claude Opus 4.5 and Claude Haiku 4.5 are an exception to the adaptive route: they interleave only with the deprecated extended thinking and a beta.